An integration developer at a logistics firm has been asked to build an internal admin panel for the collections of Plugins that staff use. Before sketching any screens, she wants to know what she can actually do through the API.

The Claude API reference answers this in its beta organization section, under Plugin Marketplaces. A plugin marketplace is the place Plugins live in, and all of the endpoints sit under `/v1/organizations/plugin_marketplaces`. Five operations are available:

```
GET  /v1/organizations/plugin_marketplaces
GET  /v1/organizations/plugin_marketplaces/{marketplace_id}
POST /v1/organizations/plugin_marketplaces/{marketplace_id}
POST /v1/organizations/plugin_marketplaces/validate_repository
POST /v1/organizations/plugin_marketplaces/validate_archive
```

In order, these list marketplaces, get one marketplace, update one marketplace, validate a marketplace repository, and validate a marketplace archive. Her panel can therefore be planned around viewing marketplaces, changing a marketplace's default installation setting, and checking a marketplace before it is connected.